**Handling text blocks that carry no citations**

Even with citations enabled, a Claude API response can contain text blocks with nothing cited, such as an introductory line or a closing remark. Parsing code should keep that text and skip the citation loop for it. The Claude Cookbook handles this in Python with the Anthropic SDK through two checks in order: `content.type == "text"`, followed by a test that the `citations` attribute exists and is non-empty.

```python
for content in response.content:
    if content.type == "text":
        block = {"type": "text", "text": content.text}
        if hasattr(content, "citations") and content.citations:
            block["citations"] = []
            for citation in content.citations:
                block["citations"].append({"cited_text": citation.cited_text})
```